`initial_context` is an optional field in `intervention_metadata.json`, the metadata file of the clinical-trial-protocol skill in Anthropic's anthropics/healthcare GitHub repository. It holds substantial documentation or detailed information that the user supplied in the initial prompt, preserving that material for later phases of protocol development. The field is conditional: if the user gave only brief answers to the core questions about the device or drug, the skill tells Claude to omit it or set it to an empty string.